**Orientation: generated and hand-written code in anthropic-sdk-typescript**

The Anthropic SDK for TypeScript is partly written by a generator and partly by hand, and the repository's CLAUDE.md describes where each kind lives.

*Hand-written directories.* The generator never touches `src/lib/` or `examples/`.

*Generator files with custom code.* The generator's own files have custom code mixed in. These include `src/client.ts` and files under `src/core/`, `src/internal/`, and `src/resources/`.

*Version.* It lives in three places: `package.json`, `src/version.ts`, and `.version-manifest.json`.

The split decides how two kinds of change are made. The first is an error for an API response. Generated code picks the error by HTTP status and, where the spec declares error codes, by code, falling back to the status's error for a code this version doesn't know. Contributors leave that mapping alone and don't hand-write such errors. Adding one means changing the spec.

The second is a bug fix in hand-written logic. Much of that logic exists in several copies, for example one for each way to send the same request, so the PR that fixes one copy fixes the others too. The guide prefers moving shared logic into an internal helper over keeping copies in step.

Generated tests play a part in CI. The `detect-breaking-changes` job takes them from the base, then runs `./scripts/lint` to learn whether they still type-check against the contributor's branch. Locally, the package manager is pnpm, and `./scripts/format` is run before pushing.